Some Claude models watch their "token budget," the context window space still free, as a conversation proceeds, and they plan their tasks around what is left. Two models do this and no others: Claude Sonnet 4.5 and Claude Haiku 4.5. Anyone choosing between them should know that Anthropic-operated platforms have retired Claude Sonnet 4.5, while retirement timing on partner-operated platforms is set by the partners. The capability is named context awareness.